Priya leads a four-person team that builds a booking site for dental clinics. She wants a way to have an AI assistant look for security holes in the team's code and then repair what it finds, without adopting a separate tool. Claude Code has had that ability since August 6, 2025, when Anthropic introduced automated security reviews in the product. The launch consisted of two features. One is a GitHub Actions integration, which reviews pull requests. The other is a new command, `/security-review`, which a developer runs inside Claude Code from the terminal. With either one, developers can ask Claude to identify security concerns and then have it fix them. Priya's team can use the command while writing code and the GitHub integration when they open pull requests.